A public library's cataloguing script sends scanned pamphlets to Claude and carries thorough type hints, some borrowed from the SDK's own modules. Its maintainer wants to know which of those borrowed names will be missing after moving from the 0.x `anthropic` Python SDK to 1.x.

Several exports were renamed or removed in 1.x. The names to look for are:

- `BetaBase64PDFBlockParam`
- `READ_MAX_BYTES`
- `ProxiesTypes` and `Transport`, imported from `anthropic`
- `AsyncTransport` and `ProxiesDict`, imported from `anthropic._types`

Where a name is imported from matters. A literal search for `Transport` also matches classes from other packages and the project's own code, and those unrelated hits are left alone. Once 1.x is installed, `pyright` or `mypy` output is a useful cross-check, because a type checker flags nearly all of the edits that the upgrade requires.